**A shortcut folder that points to another drive**

Farah's game studio keeps its tools on a second drive and has a junction under Program Files that points there. She wants Claude Desktop on single-user Windows PCs to use the Git for Windows `ssh.exe` from that folder for SSH remote sessions, and enters the junction's path in `sshClientPath`.

A non-Microsoft OpenSSH client named by absolute path must be an `.exe` file under Program Files or Program Files (x86). With Claude Desktop 4.4212.0 or later, the path must still resolve to one of those two folders with every link and junction followed, so Farah's path doesn't qualify. She installs Git under Program Files itself and names `C:\Program Files\Git\usr\bin\ssh.exe`. The exception is a per-user client under `AppData\Local`, which has its own setup and conditions.